Two `bash` calls in one Claude Managed Agents session can receive different treatment from the server when the decision is made call by call. Ahead of execution, the server weighs factors that include your intent (the things you have requested), the agent's previous calls, the call's input, and the tool itself. The permission policy that works this way is named `auto`. Claude Managed Agents is in beta.